One brand, experienced differently by each person, is the idea behind a vision of future websites called the agentic web. Each customer's experience would be unique, yet all customers would be "interacting with the same brand, grounded in its knowledge, values, and policies." The person who put it that way is Netomi President Justin Wexler, speaking about what a brand's website might look like a few years ahead.